A self-hosted environment in Claude Managed Agents needs a process that picks up its sessions and executes their tool calls. Developers who use the `ant` CLI or the Python, TypeScript or Go SDK already have one available, under the name prebuilt self-hosted workers. Memory also passes through the worker on this setup. With memory stores in self-hosted sandboxes, the agent's stored text documents are downloaded into the sandbox by your worker, which also syncs them back to the store.